Itinerary planners at a tour operator insist they ran dozens of Cowork sessions last week, but the handover tool shows only some of them. The missing ones, the developer learns, were all begun in a browser tab or on a phone.

Cowork is split across both session families of the Compliance API, and the tool reads only one. Sessions on users' machines are local sessions, captured while users are signed in with their Claude Enterprise account, and they come from the local session endpoints. Cowork sessions started on claude.ai web or mobile are remote sessions, which run in the cloud in Anthropic-managed environments and come from the remote session endpoints.

To show all Cowork work, the tool has to query both families and merge the results. Each requires a Compliance Access Key with the relevant scope and serves Claude Enterprise data only, and remote calls face a second request budget.